# Lab exercise: one toolset entry, several models

This exercise uses the Anthropic Python SDK to practice declaring Claude's browser use tool and recognizing its calls.

**Starting code**

```python
client = anthropic.Anthropic()

response = client.messages.create(
    model="claude-opus-5-6",
    max_tokens=2048,
    tools=[{"type": "browser_toolset_20260801"}],
    messages=[
        {
            "role": "user",
            "content": "Open example.com/docs and tell me how to get started.",
        }
    ],
)
print(response)
```

**Task 1. Inspect the `tools` array.** How many entries does browser use need, and which fields? *Answer:* a single entry with `type` set to `browser_toolset_20260801` and no `name` field. By default it makes 27 member tools, the toolset's individual browser actions, available to Claude.

**Task 2. Predict the printed output.** *Answer:* for `claude-opus-5-6`, the first response ends with `stop_reason` equal to `"tool_use"`. Each `tool_use` block gives a member such as `navigate` or `read_page` in `name` and includes `"toolset_name": "browser"`.

**Task 3. Explain where `name` appears.** *Answer:* it is absent from the toolset entry you send and present on the calls you receive, where it says which member to run.

**Task 4. Swap the model.** Which IDs may replace `claude-opus-5-6`? *Answer:* the other supported Opus models are `claude-opus-5-5`, `claude-opus-5`, and `claude-opus-4-8`. Sonnet offers `claude-sonnet-5-6`, `claude-sonnet-5-5`, and `claude-sonnet-5`, and Haiku offers `claude-haiku-5-5`. The supported Fable models are `claude-fable-5-2`, `claude-fable-5-1`, and `claude-fable-5`, and the Mythos models are `claude-mythos-5-2`, `claude-mythos-5-1`, and `claude-mythos-5`.